The allowed range of `agent_identity.token_lifetime` (`CMA_AGENT_IDENTITY__TOKEN_LIFETIME`) has a fixed top and a moving bottom. The maximum is `15m`, and the minimum is `limits.mcp_call_timeout` plus `1m`. On a self-hosted Claude Managed Agents server, the value is the time between an agent token's `iat` claim and its `exp` claim, and it defaults to `5m`. A token that has already been sent stays valid until the moment in its `exp` claim.